**Users often don't say how many people are flying. How do I keep that argument optional on a strict tool?**

Define the property and leave it out of `required`. Strict tool use on the Claude API doesn't demand that every property be listed there, even with `"additionalProperties": False`. This Python definition declares three properties and requires two:

```python
{
    "name": "search_flights",
    "strict": True,
    "input_schema": {
        "type": "object",
        "properties": {
            "destination": {"type": "string"},
            "departure_date": {"type": "string", "format": "date"},
            "passengers": {
                "type": "integer",
                "enum": [1, 2, 3, 4, 5, 6, 7, 8, 9, 10],
            },
        },
        "required": ["destination", "departure_date"],
        "additionalProperties": False,
    },
}
```

When the stop reason is `tool_use`, `destination` and `departure_date` are present. `passengers` may be absent, so your function should handle that case. If it is supplied, it is an integer from the list.